Lena is a junior developer at a recruiting agency, automating interview scheduling. Her server creates Zoom meetings with account-level credentials, and she has to decide how the code says whose meeting it is. She had planned to put `me` in the URL.

The Zoom plugin's guide "Automatic Skill Chaining: REST API + Webhooks" (anthropics/knowledge-work-plugins) advises against that. It states that the `ZOOM_HOST_USER_ID` environment variable is required for S2S (server-to-server) meeting creation and that code should not rely on `me`. Its Node.js example stops with an error when the variable is missing:

```js
const hostUserId = process.env.ZOOM_HOST_USER_ID;
if (!hostUserId) {
  return res.status(500).json({ error: 'missing_host_user_id', detail: 'Set ZOOM_HOST_USER_ID for S2S meeting creation' });
}
```

The value then goes into the request path, `https://api.zoom.us/v2/users/${encodeURIComponent(hostUserId)}/meetings`, so the host is named explicitly. Lena sets the variable to the ID of the user who will host the interviews.